For every pull request, the CI pipeline of a crossword-generator startup builds a throwaway place for its agent to run, adjusts it, then removes it. The team wants the pipeline's permissions trimmed to the steps it performs.

On Claude Platform on AWS that place is a Claude Managed Agents environment, and each lifecycle step has a separate IAM action:

| Action | Route |
| --- | --- |
| `CreateEnvironment` | `POST /v1/environments` |
| `ListEnvironments` | `GET /v1/environments` |
| `UpdateEnvironment` | `POST /v1/environments/{id}` |
| `ArchiveEnvironment` | `POST /v1/environments/{id}/archive` |
| `DeleteEnvironment` | `DELETE /v1/environments/{id}` |

This pipeline needs `CreateEnvironment`, `UpdateEnvironment` and `DeleteEnvironment`, each prefixed with `aws-external-anthropic:`. It can skip `ArchiveEnvironment` unless it archives. When tracing what a run did, the team should search AWS CloudTrail Data events, the type recorded for these routes and for every environment work route.